**Reference card: matching Terraform resource types to Claude API credentials**

The Anthropic Terraform provider (`anthropics/anthropic`, in beta) sorts its resources into two groups on the Claude API. Organization resources describe the organization itself and call for an organization-level credential, for example a login carrying the `org:admin` scope. Managed Agents resources, such as `anthropic_beta_agent` or `anthropic_beta_vault`, call for a credential that acts in one workspace.

| Credential | What it manages | `workspace_id` in the provider block |
| --- | --- | --- |
| Plain `ant auth login` | Managed Agents resources | Optional; must match the credential |
| Federation profile with `workspace:developer` | Managed Agents resources | Optional; must match the credential |
| Workspace-scoped API key | Managed Agents resources | Optional; must match the credential |
| Unscoped API key (not an Admin API key) | Managed Agents resources | Set it; it names the workspace (provider 0.2.0 and later) |
| Login or federation profile with `org:admin` | Organization resources | Not allowed |
| Admin API key | Some organization resources | Not allowed |

The first four rows are the ways to act in a single workspace. In the first three, the credential picks the workspace, and the provider stops if `workspace_id` names a different one. Row four is the only case where `workspace_id` does the choosing.

The last row has a narrow reach. Among the main organization types, an Admin API key handles `anthropic_workspace`, `anthropic_workspace_member` and `anthropic_external_key`. It doesn't cover `anthropic_service_account`, `anthropic_workspace_service_account`, `anthropic_federation_issuer`, `anthropic_federation_rule` or `anthropic_federation_rule_workspace`, so a configuration with those types needs an `org:admin` login or federation profile.